**Q: I've used python-pptx for years. Any known gaps when it's applied to template work?**

The pptx skill in Anthropic's anthropics/skills repository lists three things `python-pptx` won't do. It cannot duplicate a slide, since its only entry point is `add_slide(layout)`. It does not preserve formatting when you set text through `text_frame.text = "..."`, which collapses the paragraph to a single unstyled run; the skill says to assign `run.text` instead. And it cannot read the SVG or EMF formats that most template art uses, so `add_picture` raises `UnidentifiedImageError` on such files. For slide duplication, the skill provides its own script, `scripts/add_slide.py`, which handles the package bookkeeping.